**Coming from plain API calls, I keep mixing up agents, environments and sessions in Claude Managed Agents. Which one remembers the conversation?**

The session does. In Claude Managed Agents (beta), a session is an instance of an agent running within an environment, and it maintains the conversation history across multiple interactions. The agent and the environment are resources that you create separately, and each session references one of each. A practical order of work follows from that: create the agent, create the environment, then create a session that points at both by ID. When you come back to the same session with a follow-up, the earlier exchanges are still part of its history.